PricewaterhouseCoopers, known as PwC, is a global professional services firm that offers audit, tax and consulting services to businesses and organizations worldwide. Anthropic's customer Q&A with the firm, titled "How PwC trained 400 consultants on Claude Code in a single session," lists it as a large company in the professional services industry. That Q&A stated that PwC and Anthropic had recently announced an expanded alliance, with impact across client work and the firm itself.